Least agency, the principle of restricting what each agent tool can do, how often, and where, gets three practical illustrations in Anthropic's Zero Trust for AI agents guide. A database tool gets read-only queries. An email summarizer gets no send or delete rights. An API gets minimal CRUD (create, read, update, delete) operations.